**Q: We run Claude Code through a third-party provider. A message got flagged and Claude Code asked whether I wanted to switch models. Can I get rid of that question?**

Yes, set `switchModelsOnFlag` and the question is skipped. The prompt came with Claude Code 2.1.359 (January 5, 2027), which began asking whether to switch models when a message is flagged. The release made this change on third-party providers and with telemetry off, so your provider setup explains why you saw it.

Claude Code asks the question once. You can either answer it when it appears or set `switchModelsOnFlag` ahead of time so that it doesn't come up.